**Ending the copy-and-paste workaround**

A support team keeps hearing from Claude in their Slack channel that it can't reach a supplier's status site. Their lead, Fatima, has been copying the page text into threads by hand and asks the admin for a lasting fix.

For Claude Tag in an Anthropic-hosted environment, the fix is to give the channel an environment that allows the host. The environment is what the channel's sessions run on, and it has a network access setting.

A second option covers requests that go through Agent Proxy, the network boundary that checks requests leaving the sandbox, such as one a `curl` command sends. For those, the admin can add a domain entry for the supplier's host instead. A domain entry won't help pages Claude opens with its built-in fetch tool, because those follow the environment's network access setting and domain entries don't apply to them.